A developer of a board-game companion app sends the same long rulebook with every player question. She has marked the rulebook for reuse and wants proof, beyond a feeling of faster replies, that the second and third questions really reuse it.

The `usage` block of each Claude Messages API response gives that proof. With prompt caching, the rulebook sits in the system message, whose last block carries `"cache_control": {"type": "ephemeral"}`. The first request writes that prefix to the cache. On later requests that reuse it within the cache lifetime, which is 5 minutes by default, she should see:

- `input_tokens` equal to the tokens of the player's message only
- `cache_creation_input_tokens` at 0, since nothing new is written
- `cache_read_input_tokens` equal to the whole cached system message

A read count matching the full system message, together with zero creation tokens, shows that the rulebook came from the cache.